**Q: I'm not a developer. If I wanted to make an agent in Runlayer, would I have to write code and pick the model myself?**

No, the listing describes a different starting point. Runlayer Agents, a feature of the Claude-powered Runlayer platform, lets users build agents from natural language prompts, so the input is a plain description of the agent wanted. Runlayer calls these governed agents, in line with its positioning as an AI security and enablement platform. For the model question, Runlayer says it suggests the best model and harness for the agent being built. The user therefore describes the agent in ordinary language and receives Runlayer's suggestion for both the model and the harness.